**`applies_to_all_workspaces` and `workspace_id` change together in one apply**

`applies_to_all_workspaces = false`, paired in the same apply with the rule's own `workspace_id`, limits a federation rule to specific workspaces in the Anthropic Terraform provider. The `workspace_id` enables the rule in one workspace, and every `anthropic_federation_rule_workspace` enables it in one more. Afterward, the rule is enabled only where its `workspace_ids` list says, and that list can hold more than the workspace you set.

```hcl
resource "anthropic_federation_rule" "ci" {
  # other arguments

  applies_to_all_workspaces = false
  workspace_id              = "wrkspc_00000000000000000000000"
}
```